A machine learning engineer named Priya gives Claude Code an objective with the `/goal` command, and the next step depends on a long training job running in the background. She leaves for a meeting. On an older version she came back to find the session sitting idle, waiting for her, with nothing checked in the meantime.

Updating Claude Code addresses this. Version 2.1.236, released on August 19, 2026, changed `/goal` so that an idle session whose goal is parked behind long-running background work checks in automatically instead of waiting for the user to return. The first check-in comes after 30 minutes, with later ones at 1 hour and 2 hours. Priya keeps using `/goal` as before. The behavior applies when the session is idle and its goal is held up by long-running background work.